# Design note: tokens and credentials on a self-hosted Claude Managed Agents server

**Context.** An application is moving from the hosted Claude Managed Agents service to a self-hosted server. This note records how authorization and secrets are handled after the move.

**Token issuer.** Workload authorization grants that Anthropic signs aren't available on a self-hosted server, because the server is its own token issuer. The design has the server sign a token for each agent.

**Gateway tokens.** A self-hosted server can forward session metadata keys to get short-lived gateway tokens. Where it does, those keys are fixed for the session. Any update that adds a forwarded key, changes one, or removes one returns a `400` error. The code that creates sessions must therefore know the values up front and set the keys at creation. The code that updates sessions must leave those keys alone.

**Vault credentials.** Nothing can be imported from the hosted service, and the server's database starts empty. Each vault credential is created again, and the client is updated with the new IDs.

**Order of setup.** Three operations are blocked until the matching server setting is configured:

| Operation | Setting it waits on |
| --- | --- |
| Creating an `environment_variable` credential | Environment variable credentials |
| Saving an agent that names an MCP server | MCP servers |
| Creating a session with a `github_repository` resource | Git repositories |

The rollout configures the settings that the application uses first, and only then creates its credentials, agents, and sessions.